Handing a finished Claude skill to the user requires a distributable .skill file, which is made once development of the skill is complete. A skill here means a folder holding a SKILL.md file and optional bundled resources such as scripts, references and assets. Producing that shareable file is mandatory, and it is the fifth step, packaging, in the process laid out by the skill-creator skill in Anthropic's GitHub repository anthropics/financial-services.